At past planning meetings for a community health center, someone always asked, "What if we aimed lower?" and Fatima, the chief development officer, had to promise new figures the following week. She wants to answer in the room this time.

She already has a gift pyramid that Claude drew inline in the Claude app: the campaign goal broken into tiers, each with the gifts and qualified prospects it requires. She can ask Claude to turn it into an artifact, a version of the visual that she can bring into a feasibility conversation live: "Turn this gift pyramid into an artifact." During the meeting she drags the goal while stakeholders watch the prospect requirements move. For a static slide, hovering over the inline pyramid offers options to copy it as an image.